The Claude Code extensions for VS Code and JetBrains are not part of Claude Code (local mode), the term Anthropic's HIPAA configuration uses for local sessions in the terminal or in the Code tab of Claude Desktop. Both extensions continue to work after the HIPAA configuration, unified or earlier, is applied. The organization's Business Associate Agreement (BAA) with Anthropic does not cover them.